Marisol, an agronomist, has a long-running chat about soil sample files. Her IT team updated her app yesterday and told her that Claude's code can now download packages. When she asks for that in the old chat, Claude replies that its sandbox has no network access.

She should start a new conversation and attach the files there. In Chat in Claude Desktop on third-party (3P), Claude runs code in the advanced file analysis sandbox, an isolated local VM. From Claude Desktop 2.42304.0 on, its commands can reach the hosts in `allowedEgressHosts`. After an update from an earlier version this works without a configuration change, in existing conversations as well. If Claude still says in an existing conversation that the sandbox has no network access, a new conversation is the fix.

The hosts Marisol needs must be on that list; for pip, they are `pypi.org` and `files.pythonhosted.org`.